"Fix the generator, not the filter" is the rule in Claude Platform's eval health checklist for generated cases, meaning test cases that a pipeline produces for an evaluation suite (an eval). It treats a problem in the pipeline's output as a symptom of something upstream. Patching individual items leaves siblings of the same bug in the set, so the prescribed repair is to adjust the generator and regenerate the cases.